Anthropic runs the Claude service behind every Microsoft Foundry deployment, but the machines underneath can belong to either of two infrastructures. A developer configuring a Claude deployment picks between them at that step. If the Anthropic-operated service should run on Azure infrastructure, the choice is Hosted on Azure. If it should run on Anthropic's own infrastructure, the choice is Hosted on Anthropic. These two are the hosting options of Claude in Microsoft Foundry.